**Carrying the tunnel ID across an upgrade from chart 1.x**

An operator moving a Claude Platform MCP tunnel (research preview) from a 1.x Anthropic Helm chart to 2.0.0 or later does not lose the tunnel by omitting its ID. On a re-run, the chart's setup component picks up the ID already saved in the Kubernetes Secret named `mcp-tunnel`. Editing `values.yaml` ahead of the upgrade is still the step to take, because it keeps the file an accurate record. Remove `api.wif.tunnelId`, the 1.x location, and place its `tnl_...` value under the key that chart 2.0.0 introduced, `tunnel.id`.